**Organizing Contacts with Mailchimp Skills – Automations.app**

Mailchimp Skills – Automations.app is a plugin in the Claude marketplace. Its listing describes a bundle of 12 Mailchimp skills that span audience and consent, segmentation, email campaigns, automation flows, ecommerce, experiments, reporting, deliverability and read-only Marketing API planning. Three of those skills deal with the contact base and the overall condition of an account.

The first is `mailchimp-audience-architecture`, which designs the structures that hold contacts: audiences, tags, groups and merge fields. It applies to a new setup or to a consolidation of an existing one. The listing advises choosing it for durable contact organization rather than for a one-off target list.

A second skill, `mailchimp-contact-import-qa`, concerns the contact data itself. Starting from a sanitized CSV, a file of comma-separated values, it prepares a Mailchimp contact import or cleanup. It validates five things along the way: field mappings, consent provenance (where consent came from), suppression records, duplicates and safe defaults.

The third, `mailchimp-account-audit`, takes the widest view. It audits a Mailchimp account using sanitized reports or settings that the user provides, and it then prioritizes fixes in four areas, namely audience, campaign, deliverability and automation.

These three skills differ in the question that each one answers. Audience architecture decides how contacts should be organized over time, import QA checks a particular file before an import or cleanup, and the audit ranks what needs fixing across the account.